The message card in Claude on iOS carries a drafted text or email from the conversation into Messages or Mail. The user first asks for a draft, for example "Help me write a text to my team about tomorrow's meeting." Claude prepares the message and shows a preview. Tapping the card opens the Messages app or the Mail app with the content pre-filled. The user then reviews it, makes any changes needed, and sends it as they normally would.